An administrator denies long-term Amazon Bedrock bearer tokens (API keys usable for calling Claude), yet a long-term token generated afterward in the Amazon Bedrock console isn't blocked. The explanation lies in how the console works: each long-term token it produces gets a freshly created IAM user of its own. A policy placed on one existing user doesn't reach those new users. This outcome is what to expect when the blocking policy is attached to one IAM user, a placement that covers only that user's tokens.